Running on AWS or Google Cloud doesn't rule out having a low-cost model do most of the generation while a higher-intelligence model supplies the plan. Besides the Claude API, the pattern is offered on Claude Platform on AWS and on Claude Models on Google Cloud (Anthropic managed). Two limits hold in every case: the feature is still in beta, and only select models support it. Claude Platform calls this executor-and-advisor feature the advisor tool.